One set of rules is enough to reason about data removal and object-version protection in an Enterprise Frontier Safeguards (EFS) beta Amazon S3 bucket, even if names like `slab/` and `media/` show up at two levels. Delete markers, lifecycle cleanup of old versions, leftover objects, and limits on permanent deletes work for the nested prefixes as they do at the top of the customer-owned bucket. The parent prefix for the nested set, in buckets that use it, is `safeguards-data/`.